The error text `block_binding: Extra inputs are not permitted` closes the 400 that the Claude Messages API returns today for one specific mistake: a request body contains `thinking.block_binding`, but the request lacks the beta header that enables it. The message says nothing about preserved thinking itself, the check that replayed `thinking` blocks match their original conversation, so it is no proof that the check ran. The remedy is to send the header with the request:

```http
anthropic-beta: thinking-binding-controls-2026-08-01
```